**Worked example: preparing the files of an anthropics/claude-code-playground entry**

Suppose a contributor to the GitHub repository anthropics/claude-code-playground has an entry with a script, a JSON file and a dependence on an environment variable. The repository's pre-flight checklist, `_template/PREFLIGHT.md`, decides what happens to each file.

The script is a code file, so it needs two lines at the top, written in the comment syntax of its file type. Where comments begin with `#`, the header looks like this, with the year filled in:

```
# Copyright <year> Anthropic PBC
# SPDX-License-Identifier: Apache-2.0
```

If the script starts with a shebang line, the two lines go directly after it. The JSON file gets no header, because formats that have no comment syntax are exempt.

Next comes the environment variable. The contributor documents it in a `.env.example` file and never includes a real `.env`. The entry must run from a clean checkout when someone follows its README using placeholder configuration only.

The contributor then searches the entry for secrets, tokens, API keys, credentials and internal email addresses, none of which may be present. The repository's CI runs a secret scan, yet the checklist says to check by hand as well, and that check extends to screenshots and transcripts.

Finally, the README is compared with `_template/README.md`. It has to follow that template, name the public model that was used and explain how the entry was built. The last box on the checklist is ticked once the private repository's pre-flight scan passes locally.